**Hundreds of questions about one textbook**

A study app places a whole textbook in the system prompt and sends it to the Claude API with every student question. Resending that much context is where the money goes, and up to 90% of the cost can be saved by caching it. The app has to keep the opening portion of each request, called the prefix, the same down to the byte, since a single changed byte invalidates all content that comes after it. The feature that provides this saving is prompt caching, which is switched on with `cache_control` set to `{"type": "ephemeral"}`.